The Amplitude connector for Claude includes nine tools whose names start with `get_`. Its Claude marketplace listing gives them as follows:

- `get_amp_session_replay_info`
- `get_amp_taxonomy`
- `get_amp_user_data`
- `get_amplitude_agent_analytics_info`
- `get_amplitude_charts`
- `get_amplitude_context`
- `get_data_warehouse_destinations`
- `get_from_url`
- `get_session_replay_timeline`

These "get" tools are the largest group by prefix among the connector's 24 tools.